Mei tries to pick up a Claude Code conversation saved on a Linux server by typing `/resume` in Claude Desktop on Amazon Bedrock, but she can't list the folder's sessions. The folder she opened is a link that points to a data disk.

Two administrator keys limit where `/resume`, available from Claude Desktop 6.28899.6, can look. Users can't list or select saved sessions on a host that `sshHostAllowlist` doesn't allow. When `allowedWorkspaceFolders` is set, the same block applies to a folder whose real location on the host is outside that list, and to every folder when the list is empty. In Mei's case the real location is the data disk, which the list doesn't include. Her administrator can add that location to `allowedWorkspaceFolders` if sessions there should be available.